For work on Vanta's answer library, the listed tools include `addAnswerLibraryTags`, `addPendingAnswerLibraryQuestionAnswers` and `approvePendingAnswerLibraryQuestionAnswers`. Knowledge base work has `addKnowledgeBaseResource` and `addKnowledgeBaseTags`, while tag categories are covered by `createTagCategories` and `addTagsToCategory`. All seven appear in the tool list of the Vanta connector plugin in the Claude marketplace on claude.com, where access varies with the user's permissions and the features that the connected organization has enabled.